The post-drill summary of `cold-call-prep`, a skill in Anthropic's claude-for-legal Law Student plugin, has two sections that look ahead to class. "Before class tomorrow" lists specific things to re-check, such as facts the student got wrong or a rule they couldn't state. "Questions likely to come up in class" names the top 3 questions the professor is most likely to lead with.

```markdown
## Before class tomorrow:
- [specific thing to re-check — facts they got wrong, rule they couldn't state]

## Questions likely to come up in class:
- [top 3 of the 10 — the ones the professor is most likely to lead with]
```